# Questions and Answers: What a Zoom Cobrowse Agent Sees and Does

These answers come from the customer support co-browsing guide in the partner-built Zoom plugin, part of Anthropic's `anthropics/knowledge-work-plugins` repository. In that design, a support agent views a customer's browser through the Zoom Cobrowse SDK, inside an iframe on the agent portal.

**Which permissions does the agent's iframe list?**
The example portal names five in one attribute: `allow="autoplay *; camera *; microphone *; display-capture *; geolocation *;"`.

**How can an agent guide the customer?**
Three annotation tools are available for visual guidance. An agent highlights form fields with the pen tool, marks important sections with the rectangle, and uses the pointer to direct attention to a specific element.

**Which customer data is hidden from the agent?**
The guide's list of masked items has five entries: passwords, bank account numbers, credit card numbers, Social Security numbers and any field given the `.pii-mask` class.

**Where is masking configured?**
It is set in a `piiMask` object within the SDK settings. The guide's example looks like this:

```javascript
const settings = {
  piiMask: {
    maskType: "custom_input",
    maskCssSelectors: ".pii-mask, .sensitive, [data-private]",
    maskHTMLAttributes: "data-private=true"
  }
};
```

**What does a masked field look like in the customer's HTML?**
The sample form adds the class to its SSN input: `<input name="ssn" class="pii-mask" placeholder="SSN">`.

**What if an agent still sees sensitive data?**
The guide's suggested fix is to verify that the `.pii-mask` class has been applied to the sensitive fields.